**Q: I keep my cloud keys and API tokens exported in my shell profile because it's convenient. Do my MCP servers see those, or just the ones I configure for them?**

They can potentially see all of them. A locally launched Model Context Protocol (MCP) server may inherit the environment of whatever started it, so cloud credentials and API tokens exported globally in a shell profile are potentially readable by every server you run, whether or not it needs them. Move those secrets out of the profile and pass them server by server. Your MCP client's config file has per-server environment configuration, and using it means that each server receives its own credentials and no one else's.